A tax-season newsletter company names its writer jobs `newsletter-daily`, `newsletter-weekly` and so on. One Claude Platform rule should admit them all to the Claude API, so the developer entered `newsletter-` as the subject to match. Every job was refused.

The field involved is `subject_prefix` on a Workload Identity Federation (WIF) federation rule, which is checked against the JWT's `sub` claim. Despite its name, it matches by prefix only when the value ends in `*`. Any other value must equal `sub` exactly, and `newsletter-` equals none of the job names. Setting it to `newsletter-*` covers them.

The comparison is also case-sensitive, so `Newsletter-*` would not match `newsletter-daily`. When this check fails, the exchange returns `401` `Authentication failed`, and the authentication history in the Claude Console shows the reason `match_subject_prefix`.